Earlier Claude models offer a manual mode based on `budget_tokens`, known as extended thinking. Claude Opus 5 instead chooses its own amount of thinking, guided by the effort parameter, which takes the value `high` on the Claude API when a developer leaves it unset. This model-directed approach in `claude-opus-5` is called adaptive thinking.